Priya maintains a Python server that exposes her lab's sample database as tools over the Model Context Protocol (MCP). She heard that the protocol had settled on one JSON Schema version for tool inputs, and she set aside a week to rewrite her schema generation by hand.

If she builds on the MCP Python SDK, that week is probably unnecessary. SEP-1613, an MCP proposal created on 2025-10-06 and now in Final status, made JSON Schema 2020-12 the default dialect (schema version) for schemas embedded in MCP messages. It reported the Python SDK as already compatible. The SDK generates schemas with Pydantic, and Pydantic's `.model_json_schema()` produces 2020-12 by default.

SEP-1613 is kept as a historical record of the accepted design, so Priya should check the current MCP specification for authoritative requirements.